**MCP adoption keeps growing, so surely the Core Maintainer group will keep adding seats. And do companies running it in production figure in at all?**

The group isn't meant to grow that way. The Model Context Protocol (MCP) project keeps its Core Maintainer group small and delegates work instead: to Maintainers, who steward named areas, to WG Leads, who lead working groups, and to IG Facilitators, who lead interest groups.

Production users do figure in the selection. When Core Maintainers evaluate candidates, they consider whether the group reflects the breadth of MCP adoption, and that explicitly includes enterprise adopters running MCP in production. For someone who wants to lead without a core seat, WG Lead and IG Facilitator require Member status, not Maintainer status.